**Does my prompt's own formatting affect Claude's reply?**

*My system prompt is a big Markdown document with headers and bullets everywhere, because that's how I like to keep notes. Claude's answers come back full of Markdown as well. Coincidence, or am I causing it?*

Your prompt could be contributing. On current Claude models, including Claude 4.6 and later and Claude Haiku 4.5, the formatting of a prompt might influence the formatting of the response. The advice is to match your prompt's style to the output you want.

In your case, try rewriting the system prompt as ordinary paragraphs. Removing Markdown from the prompt can reduce the Markdown in the output. This is an influence and carries no guarantee, so for more control, also give explicit formatting guidance.